A graduate student in history has a folder of long journal articles saved as PDF files and a thesis chapter due. When she asks a question about one of them, a summary alone doesn't help much, because she has to find the sentence that supports each claim before she can footnote it.

CiteLLM, a plugin made by Superdocs, addresses this need. Its listing in the Claude marketplace, where it is marked "Anthropic verified," describes it this way: "Answers from your PDFs, cited to the exact passage and highlighted in an interactive viewer." For the student, that means an answer comes from her own articles, carries a citation to the specific passage behind it, and has that passage highlighted in a viewer where she can read the author's wording. The listing is at https://claude.com/marketplace/plugins/citellm.